**How one granted permission is described**

A single permission held by an RBAC (role-based access control) Role pairs something the role may do with the thing it may do it on. The Claude API expresses the first as the string field `action` and the second as the object field `resource`. A third field labels the object and never varies: `"type": "rbac_role_permission"`. Objects with these three fields fill the `data` array that List RBAC Role Permissions returns from `GET /v1/organizations/rbac_roles/{rbac_role_id}/permissions`. Use of this endpoint is limited to Claude Enterprise organizations.